# Troubleshooting questions for `anthropic_rbac_group` in the Anthropic Terraform provider

`anthropic_rbac_group` is the resource that the Anthropic Terraform provider (source address `anthropics/anthropic`) offers for managing an RBAC (role-based access control) Group as code. The provider is public beta, pre-release software. These answers cover four situations that can arise with the resource.

**Why does Terraform refuse to destroy or replace the group?**
Both operations delete the RBAC group, and the optional Boolean argument `deletion_protection` guards against that. Its default is `true`, so the guard is on even when the configuration never mentions it. Set `deletion_protection = false`, apply that change first, and then destroy or replace the group.

**`role_ids` came back as `null`. Does the group have no roles?**
That cannot be concluded from `null`. The `role_ids` attribute lists the RBAC Role IDs attached to the group, and a `null` value means that role data was temporarily unavailable. Retry to tell this apart from an empty list.

**Where did this group come from?**
Check the read-only String attribute `source_type`. A value of `"scim"` marks a group provisioned by the identity provider. A value of `"direct"` marks one that was created directly, for example in the organization's admin settings.

**The group already exists. How can Terraform take it on?**
Import it by its ID with the `terraform import` command. In this example the resource is labeled `example_rbac_group`, and the placeholder stands for the group's ID:

```shell
terraform import anthropic_rbac_group.example_rbac_group '<rbac_group_id>'
```